The design-playground template of the Playground plugin's playground skill (GitHub repository anthropics/claude-plugins-official) defines a two-column layout for the interactive HTML page it describes. Controls sit on the left, grouped under Spacing, Color, Typography, Shadow/Border and Interaction. The right side holds a live preview of the component or layout, rendered either in a mock page or in an isolated card. Below the preview is the prompt output, with a "Copy Prompt" button.